**Shader backdrop never shows in the Code tab**

*New local session, no background change. I do have another mod that sets colors, but I assumed the two would stack.*

They don't stack. A Claude Code session has one theme, and a mod that calls `$.theme.set` replaces the session's backdrop, colors, message style and sound, whichever mod set them. Your other mod may therefore be overriding the shader backdrop.

Turn off every other mod that sets a theme, then start a new local session in the Desktop app's Code tab by sending a message. If the background still doesn't change, move on to finding out why the mod does nothing. Also confirm that the Code tab runs Claude Code v2.1.326 or later, which the `Shader` element requires.